**Who can enable Claude's pull request reviews, and where**

A team that wants Claude to review its GitHub pull requests needs two things on the Claude side. The Claude organization has to qualify for the feature, and the person enabling it has to hold either the Owner role or the Claude Ship Admin permission in that organization. The same access governs later changes to the settings. That person opens claude.ai, goes to Organization settings > Claude Ship (`claude.ai/admin-settings/claude-ship#code-review`), and turns on Claude Code's Code Review there.